**Q: I work in procurement. A colleague told me everything the ai-governance-legal plugin writes gets stamped as privileged attorney work product. Will mine say that too?**

It won't, if you identify as a non-lawyer. In the ai-governance-legal plugin from Anthropic's claude-for-legal repository, the role you choose during the cold-start setup interview determines the work-product header, the label placed on every output. Lawyers get "PRIVILEGED & CONFIDENTIAL — ATTORNEY WORK PRODUCT." Non-lawyers get "RESEARCH NOTES — NOT LEGAL ADVICE," and their outputs are framed as research for attorney review. The interview lists procurement among its examples of a non-lawyer with attorney access, so choosing that option gives you the research-notes header.